Students in a law school clinic turn over every semester, so active cases pass from outgoing students to incoming ones. Claude for Law School Clinics, the legal-clinic plugin in Anthropic's claude-for-legal repository on GitHub, records those transfers as end-of-semester handoff memos, one for each active case. The memos are grouped by semester, with a separate folder for each, and those folders sit in the directory named `handoffs/`.